**Q: I'm putting together a timeline of Claude releases, and I had Artifacts down as arriving some time after Claude 3.5 Sonnet. Do I have the order right?**

The two belong on the same date. Claude 3.5 Sonnet and the Artifacts feature both became available on June 20, 2024, according to an evaluation answer in the Claude Cookbook "Retrieval augmented generation" guide, published July 2, 2024. Your timeline needs one entry, June 20, 2024, covering both the model and the feature.

In the guide's end-to-end evaluation, the reference answer and the answer generated by the RAG pipeline gave that same date for Claude 3.5 Sonnet and Artifacts, and the judge found no contradiction between them.